Everything appended to a conversation since some past API call can be carried forward word for word, while that call's input is reduced to a summary. The recipe is to resubmit that call's `messages`, unchanged, with `compaction={"type": "summarize"}`, then rebuild the history from the returned block plus the additions. In this Python snippet, `summary` is the compaction response and `recent` holds the additions:

```python
if summary.stop_reason == "compaction":
    history = [{"role": "assistant", "content": summary.content}, *recent]
```

This is keep-tail compaction, a Claude Messages API beta, cut at the end of a request already made. For thinking blocks returned to a model with preserved thinking, it satisfies the one kept-thinking condition that governs cut position.